**The `agent` field of a deployment run**

`agent` is a top-level field in the response of Get Deployment Run, the beta Claude API endpoint that returns the record of a single Managed Agents deployment execution. Its value is an object, not a bare string, and it has three members: `id`, `type` with the value `"agent"`, and `version`.

```json
"agent": {
  "id": "agent_011CZkYqphY8vELVzwCUpqiQ",
  "type": "agent",
  "version": 1
}
```